The "in prod" question is part of the planning step in the Claude Cookbook's synthetic test data meta-prompt, the prompt that asks Claude to write a test case for a prompt template. For each variable, Claude is asked to note who will supply the value in production, and to consider surface qualities along with meaning, so that the generated values come out realistic. The Python notebook words it this way:

```
You'll want to note who will be responsible "in prod" for supplying values. Written by a human "end user"? Downloaded from a website? Extracted from a database? Think about things like length, format, and tone in addition to semantic content.
```